**Code review question: is the flag optional here? A teammate wrote `Authorization: Bearer $(ant auth print-credentials)` and says it's shorter.**

Ask for a change, because that header is broken. With no flags, the Anthropic CLI's `ant auth print-credentials` prints the entire credentials JSON, not the bare token. When that JSON lands in an `Authorization` header, the request yields an empty response or an HTTP/2 protocol error.

For any header, use `--access-token`, which prints only the token of the named or active profile:

```sh
-H "Authorization: Bearer $(ant auth print-credentials --access-token)"
```